Week five of a kitchen remodel arrives, and a contractor's C# project assistant suddenly fails on every question about the cabinet specification PDF. The developer had uploaded it to Claude with a 30-day lifetime, and the job ran longer.

That lifetime is the expiry of the Claude Files API, set with `ExpiresInSeconds` on `FileUploadParams`. A message that references an expired file fails. Extending the file mid-job was never an option either, because the expiry can't be changed after the upload. The number chosen at upload must outlast the final message that will use the file.

For a remodel that may run eight weeks, `ExpiresInSeconds = 5184000` gives 60 days, within the 7,776,000-second (90-day) maximum. The upload goes through `client.Files` with no beta header, on Anthropic C# SDK 12.41.0 or later. Expiry isn't a guaranteed-deletion control.